A drone-survey company's agent asks for `export SITE=north_ridge`, then for a script that reads that variable, and the script finds it empty. The handler starts a brand-new shell for every command Claude requests. As a stopgap, the developer has been gluing earlier commands onto the front of later ones.

The Claude API's bash tool (`bash_20250124`) is designed around a persistent session. The application starts one long-lived bash process and runs every requested command inside it across tool calls. A later command then sees the working directory, the environment variables and the files that earlier commands left behind. With one process, these two inputs work in sequence:

```json
{"command": "export SITE=north_ridge"}
```

```json
{"command": "echo $SITE"}
```

Persistence comes from the application keeping that process alive, because the API itself carries no shell state between requests.